**Spot the mistakes: a fallback request in Rust**

The draft below tries to use server-side refusal fallbacks, a beta feature of the Claude API that hands a refused request to another model. It is written for the `anthropic` crate, Anthropic's beta Rust SDK, and assumes `client` came from `Client::from_env()?`. It contains three mistakes.

```rust
// Incorrect draft
use anthropic::types::beta::messages::BetaFallbacksParam;
use anthropic::types::messages::{MessageCreateParams, MessageParam};

let params = MessageCreateParams::new("claude-opus-5-6", [MessageParam::user("Hello")], 16000)
    .fallbacks(BetaFallbacksParam::Default);
let message = client.beta().messages().create(params).await?;
```

**Mistake 1: the wrong `MessageCreateParams`.** Two structs share that name. The beta client takes the one in `anthropic::types::beta::messages`, which is easy to miss because it lacks the `Beta` prefix that most types in that module have.

**Mistake 2: the wrong message type.** The beta request builds its messages with `BetaMessageParam::user("Hello")`.

**Mistake 3: no beta header.** Calling `.fallbacks(...)` sets the field and nothing more. The SDK never adds a header because a beta field was set, so `add_beta()` must name the beta separately.

```rust
// Corrected
use anthropic::types::beta::messages::{BetaFallbacksParam, BetaMessageParam, MessageCreateParams};

let params = MessageCreateParams::new("claude-opus-5-6", [BetaMessageParam::user("Hello")], 16000)
    .add_beta("server-side-fallback-2026-07-01")
    .fallbacks(BetaFallbacksParam::Default);
let message = client.beta().messages().create(params).await?;
```

The draft did pick the right mechanism. Refusal fallback middleware is absent from the Rust SDK, and server-side `fallbacks` takes its place. The exception is a platform that does not offer it, where the developer writes the retry against the fallback model.